**Previewing a standalone Node.js script in Claude Desktop**

Some servers are a single file started with `node server.js`, with no package manager command involved. To preview one in the Claude Desktop Code tab, put the script name in the `program` field of its `.claude/launch.json` entry rather than using `runtimeExecutable`. Extra flags for the script, such as `--verbose`, go in the `args` array. This entry, placed in the file's `configurations` array, launches `server.js` with that flag and uses port 4000:

```json
{ "name": "server", "program": "server.js", "args": ["--verbose"], "port": 4000 }
```